A language-learning app collects student comments after lessons. Its developer makes separate calls to Claude for each one: a call for the topic, another for the mood, a third for keywords. She also wants a number showing how sure the labeling is.

One request can return all four with structured outputs, the Claude API feature that makes Claude's response follow a JSON schema. In the Python SDK the schema can be a Pydantic model:

```python
from pydantic import BaseModel

class Classification(BaseModel):
    category: str
    confidence: float
    tags: list[str]
    sentiment: str
```

Here `category` and `sentiment` are strings, `confidence` is a floating-point score, and `tags` is a list of strings. She passes `output_format=Classification` to `client.messages.parse()` with a model such as `claude-opus-5-6`, puts the comment in the user message, and finds all four values in `response.parsed_output`.